A freelance mobile developer on the Max plan has heard that Claude Code can spread a large job across many agents working side by side. She has a big migration waiting and wants to know how to get that behavior started.

The capability is dynamic workflows, in which Claude Code writes an orchestration script, runs tens to hundreds of subagents in parallel in a single session, and checks the results before she sees them. Anthropic's announcement of May 28, 2026 gives two ways to use it. She can ask Claude to create a workflow, or she can turn on the ultracode setting. Her subscription qualifies, since the announcement listed dynamic workflows as a research preview on Max, Team, and Enterprise plans.